A ✓ beside a connector should mean that a real test call went through, for example a list or search request to a simple MCP (Model Context Protocol) tool that returned successfully. An entry in `.mcp.json` does not earn the mark, because a listed connector is merely available, while a connected one is actually responding. Mixing those two states up destroys trust, according to the cold-start-interview skill of the privacy-legal plugin in Anthropic's claude-for-legal repository, which sets this rule for Claude.